The Routines on/off setting is an admin control for Claude Code on the web. In version 2.1.280 it moved to a new location: Admin settings → Capabilities → Remote sessions. The Claude Code admin page now carries a link to the setting, so an admin who starts from that page can follow the link to reach it.